# Decision guide: delivering a skill to everyone in Claude Desktop on 3P

You administer Claude Desktop on third-party (3P), which supports MCP connectors, skills, and plugins. It is your call what the organization supplies and what users can add for themselves. You have written a skill, and every user should have it.

**Option A: copy the skill folder next to each user's own skills.** Rule this out. Claude Desktop maintains a record of the skills that a user created or uploaded, and any skill folder missing from that record gets removed.

**Option B: put the skill in a plugin.** This is the way to deliver skills to users. A plugin is a bundle that can contain skills, and the remaining question is how to distribute it.

| What your organization has | How to distribute the plugin |
| - | - |
| A git server | A plugin marketplace in git |
| A file host | A plugin marketplace over HTTPS |
| Neither of these | A directory of plugins on each device |

**What users see at install time.** Plugins from your organization install and turn on with no confirmation question. Claude Desktop 20.10192.0 or later makes a single exception for plugins from your marketplace. When the plugin's page reads **Only adds instructions for Claude** and the downloaded files turn out to be capable of more, running code for instance, Claude Desktop asks the user before installing. If users report an unexpected prompt for your skill plugin, compare what its page says with what its files can do.